**Q: Who does what when hooking a private MCP server up to claude.ai on Claude Enterprise? I need to plan the handoffs.**

Assuming Anthropic has given your organization access to MCP tunnels, the work has three steps and two handoffs:

1. An Owner (a member with the Owner or Primary Owner role) creates a tunnel and its tokens in claude.ai under **Organization settings > Tunnels**.
2. Your infrastructure team takes those tokens and runs the tunnel stack in your network. The stack is a few containers from Anthropic's published images.
3. The Owner adds a connector under **Organization settings > Connectors**.

The tokens go from the Owner to infrastructure, and the work returns to the Owner once the stack is running. Members can then use the Model Context Protocol (MCP) server through that connector.